A coworker who knows little about your task makes a useful reviewer for a prompt. Ask that person to follow the prompt as written. If they would be confused, a current Claude model, such as Claude Haiku 4.5 or a Claude 4.6 or later model, will be confused as well. The check works because Claude resembles a brilliant new employee who has not yet learned your norms and workflows, and results improve with the precision of your explanation. Anthropic calls this check the key test of its "Be clear and direct" principle.